In Claude Tag's agent identity model, a channel member without direct access to a repository can still ask Claude to read it if the channel's profile grants Claude that permission. For organizations with more complex clearance structures, Anthropic said it planned a further layer: user-level checks over the agent's scope, with Claude proceeding only if both the channel's profile and the permissions of the user making the request permit the action. Anthropic's article on agent identity called this future feature an identity-aware overlay.